**Q: Minimum arguments for the `anthropic_telemetry_destination` data source?**

One. In Anthropic's Terraform provider (`anthropics/anthropic`, public beta), the data source requires only `destination_id`, a string holding the ID of the OpenTelemetry destination you want to read. These IDs have the form `tdst_...`.

```hcl
data "anthropic_telemetry_destination" "example" {
  destination_id = "tdst_..."
}
```

Replace the placeholder with the real ID. Nothing else can be set in the block, because every other attribute of the data source, such as `endpoint_url`, `header_names` and `state`, is read-only and reports what the destination already has.